`Anthropic.Models.Beta.Messages` holds the types used with `client.Beta.Messages.*`, the beta path of the Anthropic C# SDK for the Claude API. Context editing, task budgets and the advisor tool are all beta features that are called through this path. For the advisor tool, the type is `BetaAdvisorTool20260301`. For a task budget, a `BetaTokenTaskBudget` is assigned to the `TaskBudget` property of a `BetaOutputConfig`, with the budget's own members going where the dots are.

```csharp
new BetaOutputConfig
{
    TaskBudget = new BetaTokenTaskBudget { ... },
}
```